**A Go service sorting bike-share complaints starts failing**

A bike-share operator's Go service has Claude sort rider complaints into JSON with a category and a station. It was written for Claude Sonnet 4.5 and passes its format through the `output_format` parameter. During the move to Claude Sonnet 5.6, someone clears out the beta headers, and the calls return 400 errors.

`output_format` is deprecated, and Claude Sonnet 5.6 rejects it when the `structured-outputs-2025-11-13` beta header is missing. The value should move to `output_config.format`, the structured outputs setting, which the Go SDK spells `OutputConfig.Format`.

Other languages spell it as follows: C# also uses `OutputConfig.Format`, Java and PHP use `outputConfig.format`, and Ruby uses `output_config.format_` with a trailing underscore. The change applies to code coming from Claude Sonnet 4.5 or Claude Haiku 4.5.